**Giving a model desktop tools from TypeScript**

Letting a model take screenshots, click and type on a desktop does not take a separate `tools[]` entry per action. The Anthropic TypeScript SDK covers the family with a single entry, and each tool inside it (`screenshot`, `left_click`, `type` and the others) is what SDK identifiers call a member. The code that actually reaches the desktop is yours to supply, since the SDK ships none: extend the beta class `BetaAbstractComputerToolset20260801` with whichever tools your backend can perform. That single entry is the computer toolset, `computer_toolset_20260801`.